**Review comments on an upgrade note for an Anthropic C# SDK project**

A developer submitted this note ahead of a dependency upgrade:

```text
Packages in use: Anthropic, Anthropic.Bedrock
Release notes checked: root changelog of anthropics/anthropic-sdk-csharp
Remark: Anthropic.Aws is another name for Anthropic.Bedrock
```

**Line 1.** The names are valid. `Anthropic` is the core Anthropic SDK for C#, and `Anthropic.Bedrock` is the Bedrock provider. Both come from the same repository, which is a workspace holding multiple packages. Besides these two it contains `Anthropic.Foundry`, `Anthropic.Vertex`, `Anthropic.Aws`, `Anthropic.GoogleCloud` and `Anthropic.Mcp`.

**Line 2.** This check needs to be redone. The root changelog is only a list of the workspace's packages. Release notes and version history are kept per package, each in its own changelog. Since the project uses two packages, please read two changelogs: the one for the core `Anthropic` package and the one for `Anthropic.Bedrock`.

**Line 3.** Please remove this remark, because it is incorrect. `Anthropic.Aws` is the AWS provider, a separate package from the Bedrock provider, and it keeps a separate changelog. Notes read for `Anthropic.Aws` would not be the version history of the package that this project uses.

The revised note was approved:

```text
Packages in use: Anthropic (core SDK), Anthropic.Bedrock (Bedrock provider)
Release notes checked: Anthropic changelog, Anthropic.Bedrock changelog
Remark: Anthropic.Aws (AWS provider) is a separate package, not used here
```